# Anatomy of the back-channel token request

One request in Sign in with Claude (a Beta Service that can change) goes straight from your server to Anthropic. It trades the authorization code from the callback for an ID token, so that token never travels through the browser. No SDK covers `auth.claude.com`, so this Python example uses `httpx`:

```python
import httpx

def redeem(code, code_verifier, client_id, redirect_uri, assertion):
    response = httpx.post(
        "https://auth.claude.com/v1/oauth/token",
        json={
            "grant_type": "authorization_code",
            "code": code,
            "code_verifier": code_verifier,
            "redirect_uri": redirect_uri,
            "client_id": client_id,
            "client_assertion_type": "urn:ietf:params:oauth:client-assertion-type:jwt-bearer",
            "client_assertion": assertion,
        },
    )
    response.raise_for_status()
    return response.json()["id_token"]  # not yet validated
```

**Timing.** Call it immediately after the callback checks pass. A code can be used a single time and lasts 5 minutes.

**Inputs.** The `code_verifier` is the PKCE value stored when sign-in began. The client assertion is a short-lived JWT from your identity provider. A public client omits both assertion fields, and an app with a client secret sends `client_secret` in their place.

**Output.** The JSON reply has `access_token`, `token_type` (`Bearer`), `expires_in` (3600 in Anthropic's example), `id_token` and `scope`. The function keeps only `id_token`, because sign-in doesn't need the access token.

**Next step.** The ID token is a JWT of claims, facts about the user that Anthropic signs. Before trusting them, verify the signature with a JWT library and Anthropic's public keys, found at the `jwks_uri` in the discovery document. Permit only your app's algorithm, ES256 unless you switched the app to RS256, and not the full list in the discovery document.

**Caution.** If an authentication library normally makes the token request, replacing it with this one might cause the library to skip security checks.